**Battlecard libraries built with Claude**

A battlecard is a reference that prepares salespeople for deals against a particular competitor. A battlecard library gathers several of them in one spot, so larger patterns become visible. Claude can assemble such a library from a company's own records. It reads hundreds of deal notes from a CRM and picks out recurring themes within minutes. It then produces a competitive dashboard covering multiple competitors, each with a battlecard of talk tracks, objection handling scripts and positioning strategies. The user contributes strategic insight and refines the result.

The dashboard can open on an overview page. One card per competitor shows win rate, trend direction, average deal size and sales cycle. Detected patterns appear with frequency data, and the win rates against each rival sit side by side. In one sample dashboard, those rates were 72% versus DataGuard, 81% versus BackupPro and 68% versus SecureVault.

The library can also be revisited. Claude is able to follow shifts in a competitor's positioning from one quarter to the next, which helps a team anticipate the competitor's next moves. A user can have it compare current intelligence with an earlier quarter's battlecard and judge whether the counter-messaging needs an update.

One limit applies throughout. Claude's strength is spotting patterns in deal notes and synthesizing information across competitors. Specific competitor pricing, feature launch dates and customer names always need a double-check before a card is shared. Telling Claude to add citations and reference links makes that check easy.